**Recipe: organizing an eval set so a hillclimb report groups it usefully**

**Goal.** Produce `examples` for a hillclimb `state.json` (schema v2, read by the renderer that creates `report.html`) so that rows cluster by topic and can be filtered further.

**Step 1: write the required core.** Every test case is an `Example` with a string `id`, a string `prompt` and `results`, which maps variant ids to arrays of `RepResult` (one entry per repetition). Include `results` even when a variant has no reps for the case; an empty array is permitted.

**Step 2: choose the grouping key.** `tags` is ordered. Whatever stands at `tags[0]` is the key the UI clusters rows by, the job that schema v1 gave to a singular `category` field. Entries after it are secondary filters.

**Step 3: assign a split, if you use splits.** `split` is optional and takes one of three strings: `"train"`, `"val"` or `"test"`.

**Step 4: park extra data.** Anything arbitrary that should travel with the case fits in the optional `meta` object.

**Step 5: add input files.** List them in `attachments`, each as `{ kind?, ref, alt? }`. In the transcript view they appear above the first user turn.

```json
{
  "id": "geo-031",
  "prompt": "Which route on this map is shorter?",
  "split": "val",
  "tags": ["maps", "multi-step", "image-input"],
  "meta": { "author": "rk", "batch": 4 },
  "attachments": [{ "kind": "image", "ref": "maps/031.png", "alt": "Two routes" }],
  "results": { "baseline": [], "v1": [] }
}
```

This row clusters under `maps`. Moving `multi-step` to the front of `tags` would cluster it there instead and turn `maps` into a secondary filter.